A prompt cache either survives or breaks when the Claude API manages a conversation's context, and the strategy in use decides which. The cache is preserved while thinking blocks stay in context, and it is invalidated from the spot where they get removed; that describes `clear_thinking_20251015`. Cached prefixes are invalidated whenever tool results get removed; that describes `clear_tool_uses_20250919`. These two strategies, thinking block clearing and tool result clearing, make up the server-side part of context editing, a beta feature (header `context-management-2025-06-27`).